**Which response field tells my MCP client that a feature is deprecated? I heard it's in `_meta`.**

SEP-2596 defines no such field. The Model Context Protocol's Specification Feature Lifecycle and Deprecation Policy, created 2026-04-17, mentioned a `_meta` deprecation field on responses only as an example of a possible wire-level signal, comparing it to the Kubernetes `Warning` header. It would help implementers who don't use an official SDK and don't read the changelog. However, adding it would be a Standards Track change, and SEP-2596 is a Process SEP that does not change protocol behavior, so the idea was listed as an open question. Don't build on that example; consult the current specification and changelog for what the protocol actually defines.